A debugging script may need to look at the headers that came back with a Claude reply and then process the reply as usual. The Anthropic Python SDK supports both from a single request. You pass the familiar `model`, `max_tokens` and `messages` arguments, inspect `raw.headers`, and call `raw.parse()` to get the regular `Message`. The entry point that returns this raw object is `client.messages.with_raw_response.create`.

```python
raw = client.messages.with_raw_response.create(
    model="claude-opus-5-6",
    max_tokens=1024,
    messages=[{"role": "user", "content": "Name three rivers."}],
)
print(raw.headers)
message = raw.parse()  # what messages.create() would have returned
print(message.to_dict())
```